# Choosing between a macOS and a Windows host for Claude Desktop SSH remote sessions

Claude Desktop can run an SSH remote session, including the Claude Code engine, on a Linux, macOS, or Windows host. For a team deciding between a Mac and a Windows machine, these are the differences.

| | macOS host | Windows host |
| - | - | - |
| Architecture | x86_64 or arm64 | x64 or arm64 |
| Shell | A POSIX shell | PowerShell |
| Claude Code's MCP server logs | `~/Library/Caches/claude-cli-nodejs/` | `%LOCALAPPDATA%\claude-cli-nodejs\Cache\` |

Linux has the same architectures and shell as macOS, and its MCP server logs are in `~/.cache/claude-cli-nodejs/`. On every platform, Claude Code's system requirements apply, and git features depend on `git` being on the path.

If you choose the Mac and users reach it through Remote Login, decide where projects go. Desktop, Documents, and Downloads are closed to SSH sessions unless the host's administrator grants full disk access to all remote users, so keep projects in other folders.

If you choose Windows, run Microsoft's OpenSSH Server. Under any other SSH server, a dropped connection ends the engine.

Neither choice removes the need for `downloads.claude.ai` on devices. The offline installer lifts that need only for Linux x64 and arm64 hosts. With the regular installer, devices must reach the address whatever the host. The host downloads the engine from there when it can, and when it can't, the device downloads the engine and uploads it.